Dana, a product manager at an online service, notices that her team's prototype support agent agrees with nearly every customer request. Its instructions say little more than "be helpful," and she assumed that good judgment would follow.

This pitfall of vague system prompts is what the customer-support breakout in Anthropic's agent-sdk-workshop repository demonstrates. In that exercise, a prompt that only says "be helpful" and lists no investigation steps gets interpreted as "give the customer what they asked for." On ticket T-1050, the breakout's agent then typically refunds a legitimate $149 charge on a past-due account.

The careful starting `SYSTEM_PROMPT` in `config.py` has three elements that the lazy prompt lacks: look up the customer, search the knowledge base, and add a note explaining the reasoning. Dana can run `./workshop breakout customer-support`, try T-1050 with each prompt, and show her team the difference.